The `content-creation` skill in Anthropic's marketing plugin gives landing pages a seven-part structure. It begins with a headline stating the primary benefit in under 10 words and a subheadline that adds supporting context. The hero section combines those with the primary call to action (CTA) and a supporting image or video. Next come 3-4 benefit-driven value propositions with icons or images, social proof (testimonials, logos, stats, case study snippets), objection handling through an FAQ or trust signals, and a final CTA repeating the primary one.